**Q: Once I've got tables in Grasp, I assume Claude can query them and export them too, not just display them. Am I right?**

You are. The Grasp connector, which brings private-market deal data into Claude, has six tools for reading, querying and exporting tables:

- `grasp_get_table`
- `grasp_list_tables`
- `grasp_get_table_rows`
- `grasp_query_table`
- `grasp_describe_table`
- `grasp_export_table`

Querying is handled by `grasp_query_table` and exporting by `grasp_export_table`. The other four, as their names indicate, fetch a table, list the tables, return a table's rows and describe a table. Grasp's Claude marketplace listing names this capability directly, saying users can "query and export exhaustive data tables."